The Claude Tag connection check, run from the console when a custom gateway is connected, only registers the gateway when it passes. Claude uses the gateway once two more things are in place: the gateway is in an Access bundle attached to the scope of the channels that should use it, and that scope's custom instructions name its address. The README of the Claude Tag gateway sample gives this example instruction line, with a placeholder address: "Internal APIs are behind https://gateway.example.com. Call GET /list-services there to see what is available."